**Q: Print rules for Word handouts in `k12-lesson-plan-creation`? Anything banned?**

Two shortcuts are ruled out on the Word path, where this skill from anthropics/k12-teacher-skills renders `lesson.json` into Word documents. Markdown pipe tables are never used; a `table` or `data_table` block takes their place. A number line is not typed as a digit string; the `number_line` block draws it.

The print-safety rules also settle where displayed material goes. Anything the teacher displays lives in the lesson plan's Materials and phase script, and a student page carries only what is printed on it.